The `networking` object on an `environment_variable` vault credential in Claude Managed Agents (beta) determines, through its `allowed_hosts` array, the outbound hosts for which the real secret may be substituted. `"type": "limited"` goes with an explicit list, and `"type": "unrestricted"` is for callers whose domains cannot be enumerated ahead of time. A limited Python example:

```python
"networking": {
    "type": "limited",
    "allowed_hosts": ["api.notion.com"],
},
```

Limiting is strongly recommended, since it prevents the key from ever being shared with unauthorized hosts.